**Auditing OpenAI calls before a Claude trial**

Before running existing OpenAI SDK code against Claude, sort its calls by the OpenAI API that each one uses. Calls made in the Chat Completions style, which reach `POST /v1/chat/completions`, are on the route that Claude accepts. Any call built on the Responses API at `POST /v1/responses` has to be rewritten as a Chat Completions request. The reason is a limitation of the Claude API's OpenAI SDK compatibility layer, which has no Responses API support.